If the API returns an HTTP error, such as a rate limit or a plan usage limit, to the final request of a plugin eval run, Claude Code v2.1.299 and later skip grading for that run and give it a score of 0. Lowering `--threshold` will not make `claude plugin eval` succeed, because the command exits non-zero regardless of the threshold and the scores. The sign of this situation is the stderr warning "ended on an API error and scored 0 without grading".